**`bootstrapHeaders` and `bootstrapHeadersHelper`**

`bootstrapHeaders` and `bootstrapHeadersHelper` are the keys of Claude Desktop's request-headers mode for authenticating to a bootstrap server, the HTTPS endpoint at `bootstrapUrl` that returns configuration. `bootstrapHeaders` is a JSON object of headers that the app sends on every bootstrap fetch. `bootstrapHeadersHelper` is the absolute path of an executable that prints such a JSON object on stdout. An admin can set either key or both. They replace the approach of embedding `user:password@` in `bootstrapUrl`, which the app refuses.